**Bug hunt with answers: a Java client for Claude message batches**

A student's program uses the Java SDK to send requests through the Claude Message Batches API, which handles Messages API requests asynchronously. Four defects were found. Each is described here with its correction.

**Defect A.** The program passes a `MessageCreateParams` object to `Request.Builder.params(...)`.
*Fix:* that method takes only `BatchCreateParams.Request.Params`, the type that holds the message settings of one batch request. Build it with `BatchCreateParams.Request.Params.builder()`.

**Defect B.** The completion check treats the processing status as a Java enum.
*Fix:* `processingStatus()` returns a class, so the test uses `equals`:

```java
boolean done = batch.processingStatus().equals(MessageBatch.ProcessingStatus.ENDED);
```

**Defect C.** For successful requests the program prints the outcome object and never reaches Claude's words.
*Fix:* go from the succeeded outcome to its message, then to the content blocks, then to the text of each block that has text. Here `response` is one `MessageBatchIndividualResponse` from the batch's results:

```java
String id = response.customId();
response.result().succeeded().ifPresent(ok ->
    ok.message().content().forEach(block ->
        block.text().ifPresent(text -> System.out.println(id + ": " + text.text()))));
```

**Defect D.** Failed and expired requests disappear from the report.
*Fix:* add a branch for each. The error of an errored request is reached through two nested calls, `failed.error().error()`. A request reported by `expired()` has to be submitted again.

```java
response.result().errored().ifPresent(failed ->
    System.out.println(id + ": " + failed.error().error()));
response.result().expired().ifPresent(expired ->
    System.out.println(id + ": expired - resubmit"));
```

Canceled requests have their own accessor, `response.result().canceled()`, handled with `ifPresent` in the same manner.